A creator who analyzes their practice and decides to keep AI out has reached a legitimate result. So has a creator whose analysis leads to integrating AI. The case to avoid is landing on either position by default, without having done the analysis. This view of "no AI" and "AI integration" as equally legitimate outcomes is a key takeaway of the first lesson in "AI Fluency for Creative Work," a course on Claude Academy.